**Our leadership is asking a fair question. Once we turn on the Microsoft 365 connector in Claude for Government, can Claude see everything in our Microsoft 365 on anyone's behalf?**

No. After an administrator configures the Microsoft 365 connector, each member of Claude for Government connects Microsoft 365 individually in Claude Desktop, using their own work account. Claude then reaches only what that particular member can already open.

A file that a member can't open in Microsoft 365 is therefore out of Claude's reach for that member too. Plan to tell members about this step, because the administrator's setup on the Config page is followed by each person connecting their own account in the app.